While filling a grid, a crossword-construction helper makes many tiny dictionary lookups. The prompt rarely gets large, yet its author would like stale definitions removed after a few dozen lookups, and a size limit feels like the wrong measure.

On the Claude API, the context editing beta (header `context-management-2025-06-27`) includes tool result clearing, `clear_tool_uses_20250919`. Its `trigger` option, the threshold that starts clearing once exceeded, can be written in either of two units. With `input_tokens` it follows prompt size; the default is 100,000 input tokens. With `tool_uses` it follows how many times tools have been used, which suits the crossword helper. In Python:

```python
context_management={
    "edits": [
        {
            "type": "clear_tool_uses_20250919",
            "trigger": {"type": "tool_uses", "value": 30},
            "keep": {"type": "tool_uses", "value": 5},
        }
    ]
}
```

When clearing runs, the oldest lookups go first and the 5 most recent remain.